**`components` is not a full list of declarations**

`components` on a plugin version in the Claude Enterprise Plugins API omits four kinds of declaration: monitors, LSP (Language Server Protocol) servers, workflows, and app settings. An empty list is therefore no evidence that the version is `contained`. The `reach` field counts everything the version declares, so a version with no listed components can read `privileged`, or `remote` if something else it declares makes it so.